**Bounding where self-hosted session code can connect**

Sessions in a Claude Code self-hosted environment (public beta, Team and Enterprise plans) execute model-directed code, and that code can attempt a connection to any host. What limits where those attempts end up is a network-layer control that allows only listed destinations, known as default-deny egress. The product has no way to check that the control is in place and no way to impose it. Each environment you run therefore needs the restriction configured by you, at the network boundary you operate.